Longer summaries need more output space. When Anthropic tested the compaction beta, Claude Opus 5.6 summarized conversations at greater length than Claude Opus 5.5, and a cap of 4,096 tokens often left a long conversation with no summary. A floor of 16,000 is recommended, or 64,000 with streaming when effort is `xhigh` or `max`. The setting to change is the Claude API parameter `max_tokens`; a Go or C# developer looks for `MaxTokens`, while a PHP or Java developer looks for `maxTokens`.